**Our client has collected beta headers since Claude Opus 4.5. Keep them all for Claude Opus 5.6?**

No. Remove the beta headers that Claude Opus 5.6 doesn't need. This cleanup is a migration step for Messages API code that starts from Claude Opus 4.7, Opus 4.6, Opus 4.5 or Opus 4.1. It isn't listed for Claude Opus 4.8, Opus 5, Opus 5.5 or the Sonnet starting models. The instruction targets the unneeded headers only, so go through your client's headers one by one instead of deleting the whole set, then test the trimmed requests in a development environment.